`b12-website-editor`, also called B12 Website Editor, is one of the two skills in the B12 plugin on the Claude marketplace. Its job is to edit and improve a B12 website that is already live, and it does this through Claude's browser access in Claude Cowork. When the skill is in use, Claude can take screenshots, scroll, click, and type directly into the B12 editor, which is how it applies design changes to the site.